**Rewritten commands keep their sandbox in Claude Code 2.1.326**

When a permission hook or SDK host approves a command and rewrites it in the process, Claude Code 2.1.326 keeps the new command sandboxed, provided the original command was checked as a sandboxed one. The changelog gives the approver an option for this case, which is to add `dangerouslyDisableSandbox: true`. A second sandbox change in that version concerns one subcommand, for which `sandbox.excludedCommands` has no effect any more:

```bash
claude mcp serve
```